`CLAUDE.md`, the contributor guide of Anthropic's `anthropic-sdk-rust` repository, treats two options that conflict as an error and not as a warning. It attaches a compatibility condition: rejecting an option that the SDK used to ignore is a breaking change, so the option is deprecated first. Two output rules sit alongside this one. Secrets are kept out of errors, logs and debug output, and library code never prints to stdout.